Suppose you copied the deploy command from the Claude Console, typed a different bucket name into it, and ran it in AWS. For a customer-owned Amazon S3 bucket under Enterprise Frontier Safeguards (in beta), the prescribed response to the resulting test failure is to report it to your Anthropic account team. This applies when the altered command came from the **Connect storage** dialog and **Test setup** then failed with the message beginning "Anthropic could not assume the verify role".